**Attaching a Python function to an event and a tool**

To have the Claude Code application invoke your function for the `PreToolUse` event on the Bash tool, the Claude Agent SDK for Python needs three things: the event name, a matcher and the callback. The matcher `"Bash"` and the list of callbacks go into one object, a list of those objects is keyed by the event name, and the resulting options are opened with `ClaudeSDKClient`. That object is a `HookMatcher`, and the dict is the `hooks` option of `ClaudeAgentOptions`.

```python
from claude_agent_sdk import ClaudeAgentOptions, ClaudeSDKClient, HookMatcher

async def check_bash_command(input_data, tool_use_id, context):
    return {}

options = ClaudeAgentOptions(
    hooks={"PreToolUse": [HookMatcher(matcher="Bash", hooks=[check_bash_command])]}
)

async with ClaudeSDKClient(options=options) as client:
    ...
```